The release manager for a bike-share app's support agent is used to undoing a bad deploy by redeploying yesterday's build. She pencils in the agent server's update for a weekday afternoon on the same assumption.

Moving self-hosted Claude Managed Agents to 0.20.0 differs from that routine in two ways. First, the server is unavailable while the releases are switched, so the work needs a planned maintenance window. Second, the upgrade includes a migration, which is a change to the database schema, and it can't be undone.

Going back to the earlier release might therefore mean restoring a database backup. A restore loses everything written after that backup was taken, including rider conversations stored since then. She reschedules for a quiet period and treats the backup as the point that a rollback may return to.